**Q: I assume a government agency using Claude on Vertex AI has to stand up and maintain its own servers for the models. Correct?**

No. Claude on Google Cloud's Vertex AI is offered as fully managed and serverless models delivered as APIs, so an agency does not need to provision or manage infrastructure. Anthropic made this point in its April 2, 2025 announcement that Claude was authorized for FedRAMP High and DoD Impact Level 2 (IL2) workloads on Vertex AI, noting that agencies could implement AI solutions meeting their technical and security needs without that infrastructure work. The setup Anthropic described consists of configuring Assured Workloads in Google Cloud, accessing the models through the Vertex AI Model Garden, and building with the Vertex AI API endpoints.